**`claude agents --json` lists my session as `my-app-3f`. Why won't `claude --resume my-app-3f` work?**

That label is the default display name, and it isn't a resume handle. Claude Code assigns one to an unnamed interactive session when it starts, combining the working directory's name with a two-character suffix. It appears in listings of running sessions, such as `claude agents --json` output, until a name you set or a generated title takes its place. Before v2.1.341, the default display name stays until you name the session or accept a plan.

Of the two labels Claude Code assigns to unnamed sessions, only the generated title works for resuming. You can also set your own name with `/rename auth-refactor` and resume with that, or use the session ID.